**Q: My Claude message batch finished last week and I haven't downloaded anything yet. How long do I have? I'm assuming the clock started when it finished.**

Results from the Message Batches API are available for 29 days, and the count starts when the batch is created, not when it finishes. Work out your deadline from the day you submitted the batch. A batch takes at most 24 hours to process, so one that finished last week is still well inside the window.

If you need the output beyond those 29 days, retrieve it and save it in your own storage before the window closes. The Java SDK call for reading the results is `client.messages().batches().resultsStreaming(batch.id())`.